**Seeing every place Plugins live in a Claude Enterprise organization**

An administrator who wants an inventory of where Plugins are kept needs both the organization's shared marketplaces and the personal marketplaces of its members. One Claude API endpoint covers both groups and puts the most recently created marketplace at the top. That endpoint is `GET /v1/organizations/plugin_marketplaces`, called List Plugin Marketplaces. It belongs to the Plugins API (beta), so it works for Claude Enterprise organizations, but not for Claude Platform (Claude Console) organizations or those with HIPAA readiness enabled.